**What are the exact tool names for scanning in the Snyk Security plugin for Claude? I need the identifiers.**

The Snyk Security listing in the Claude marketplace includes six tools for scanning and bills of materials:

```
snyk_code_scan
snyk_sca_scan
snyk_iac_scan
snyk_container_scan
snyk_sbom_scan
snyk_aibom
```

Five of the six end in `_scan`, and `snyk_aibom` is the exception. The abbreviations inside the names also appear in the plugin's supported scanning types: SCA is Software Composition Analysis, IaC is Infrastructure as Code, SBOM is Software Bill of Materials and AIBOM is AI Bill of Materials.